**Walk me through the promptable classification for a Claude feature, step by step?**

Put yourself in the seat of an end customer (one of your own customers) and answer two questions about the offering:

1. Can they tell Claude what to do in their own words?
2. Can they get back whatever they ask for?

Yes to both means the offering is promptable. A no on either question, or on both, makes it non-promptable, with one condition: your product has to enforce that no. A limit that you intend but don't enforce doesn't count, and neither does a system prompt alone. The result matters on Claude Platform when you offer end customers Enterprise Frontier Safeguards (EFS) or, on certain models, zero data retention (ZDR).